A research librarian complains that newly catalogued papers never appear in the sidebar of the lab's Model Context Protocol (MCP) client until the app is restarted. Tomasz, who maintains the client, finds that it reads the set of available documents once at startup and never hears about additions.

Under the MCP 2026-07-28 specification, a server can tell a client that the list of resources it can read from has changed. The method is `notifications/resources/list_changed`, and its schema type is `ResourceListChangedNotification`. This server-to-client notification is optional. It is delivered only on a `subscriptions/listen` stream, and only if the client requested it with the `resourcesListChanged` filter field. Tomasz's client had never made that request, so nothing was sent. After he adds the field, he reloads the sidebar on this message:

```json
{
  "jsonrpc": "2.0",
  "method": "notifications/resources/list_changed",
  "params": {
    "_meta": {
      "io.modelcontextprotocol/subscriptionId": "listen-1"
    }
  }
}
```